A Helm operator whose Claude Enterprise MCP tunnel points at the wrong domain or ID starts in the values and deploys nothing yet. By default the commands read `values.yaml` and assume the install is named `mcp-tunnel`, so a differently named install swaps in its own name throughout, unless a step says otherwise. The entries to correct are `tunnel.domain` for the domain and `tunnel.id` for the ID. For a research preview tunnel, this applies only from release 3.0.0.